An engineer is reading through a cookbook example to find where the arithmetic happens and where the commentary on the numbers comes from, because a colleague has questioned one result and one explanation.

The analyzing-financial-statements skill in Anthropic's claude-cookbooks repository lists two scripts and gives each a separate job. `calculate_ratios.py` is the main calculation engine for all financial ratios. `interpret_ratios.py` provides interpretation and benchmarking, that is, explaining ratios and comparing them with industry reference points. For a question about how a value such as the quick ratio was computed, the engineer opens `calculate_ratios.py`. For a question about how that value was judged or compared with its industry, the file to read is `interpret_ratios.py`.